**Q: Claude watermarks its text, so surely there's a public tool where anyone can paste a paragraph and test it?**

Not at present. Detection of Claude's text watermark is in private preview. It is available to eligible organizations, such as regulators, law enforcement, media, fact-checkers, independent researchers, educational organizations, and EU civil society groups. Select enterprises can also get it when they need to check marks on their own Claude outputs to meet their obligations under the EU AI Act.

Anthropic plans to expand access to the detection API over time, and you can register interest through the Claude Watermark Detector Access Request Form. Files are a different case: the free Claude Content Checker tells you whether a file contains a Claude-issued Content Credential (C2PA metadata).